**Which scopes Claude Desktop requests at sign-in**

At sign-in to a managed MCP server, Claude Desktop asks for the scopes that the server advertises unless the administrator has named specific ones. To choose them, type a space-separated list into the **Scope** field of the **Bring your own client** settings in the Enterprise Admin Console. Leaving the list blank is not always allowed. An entry that sets **Tenant ID**, turns on either of the two **Auto-connect** switches, or turns on **Omit resource parameter** must have **Scope** filled in.